A cardiologist planning a blood pressure study hopes to start the last drafting stage, leave for clinic, and return to a finished protocol. He asks whether it will run unattended and whether it rewrites everything from the beginning.

With the clinical-trial-protocol skill from Anthropic's anthropics/life-sciences repository, neither happens in Step 4, the operations and statistics subskill. The sample size calculation is interactive and requires user input. The skill asks the user for statistical parameters, such as the expected effect size for a continuous endpoint, and then runs `scripts/sample_size_calculator.py`. This happens before Section 9 is generated, so he needs to be present with those figures.

Step 4 also limits its scope. It stays within token limits by generating only Sections 8-11, which go into `waypoints/04_protocol_operations.md`. Earlier sections stay in the files from Steps 2 and 3.